The Leadfeeder plugin for Claude is used in two stages. First, the user installs the plugin and signs in with their own Leadfeeder account. After that, the user describes what they want and Claude picks the right skill from the plugin. The request might be a brief on today's website visitors, research on a company that visited, the right contacts to reach, or a draft of personalised outreach.